**Q: Can you walk me through a concrete example of a Zendesk custom agent at work?**

Anthropic's Zendesk case study uses incident triage as its example of a custom agent, an AI agent that a Zendesk customer creates and that runs on Claude. When a lot of similar tickets come in at once, the agent notices. It files a Jira issue, posts in Slack to let engineers know, and tells the affected customers that the problem is being worked on. Once the fix ships, the agent closes all the related tickets and adds a note explaining what went wrong.